Which of the company's approved prompt templates do people actually use? A developer at a freight brokerage tries to answer by comparing each template, character for character, with `user` messages from cloud Cowork transcripts. Some messages that clearly began as a template fail the match because they hold extra sentences.

In any remote session, Anthropic's servers can add text for Claude to a `user` message. The Compliance API transcript (Claude Enterprise) leaves out some of that added text and doesn't always mark the part that stays. A `user` message is therefore not guaranteed to be only what the person typed, and not guaranteed to be everything Claude saw.

Exact equality is the wrong test. Checking whether a `text` block contains the template tolerates the additions. Stripping them first is unreliable, because unmarked added text cannot be told apart.